**When a JSON-RPC error occurs while an MCP task is running**

After an MCP server has handed back a task handle for a tool call, the work behind it can still run into a JSON-RPC protocol error. The client learns of it by polling `tasks/get`. The JSON-RPC error itself is mandatory (MUST) in the response's `error` field, while diagnostic detail in `statusMessage` is recommended (SHOULD). The task's status at that point is `failed`. SEP-2663, the Tasks Extension proposal created 2026-04-27, lays down this behavior as accepted at Final status, without any protocol changes that the current specification has made since.